The "Common Issues" guide in the Zoom plugin for Claude, hosted in anthropics/knowledge-work-plugins, has an entry on platform build and runtime issues in Zoom Video SDK React Native apps. It advises verifying that the React Native version and the package version are compatible. After package changes, it says to reinstall the pods and Gradle dependencies. The entry's last check is to validate the native bridge files and the linked binaries.